Taking a plugin out of a Claude Tag Bundle with a plan to restore it later isn't safe for every Claude organization. Some can't add plugins through the Claude Tag API (beta, Claude Enterprise organizations only), nor repositories, credentials, or domain entries, so putting the item back might be impossible. Asking the Anthropic account team shows what a given organization is able to change. Organizations in this position are called organizations with restricted changes.